**Our internal tools live on a private network. To let a cloud agent reach them over MCP, we'd have to open ports or publish an endpoint, wouldn't we?**

No. MCP tunnels in Claude Managed Agents connect agents to systems inside a private network over an outbound-only connection, so no exposed ports or public endpoints are required. Anthropic described this in its April 22, 2026 article on reaching production systems, where it argues that production agents tend to land on the Model Context Protocol (MCP). Those agents increasingly run in the cloud so they can scale and operate continuously, and the systems they need are cloud-hosted too, often remote and behind auth. MCP supplies the common layer there, and tunnels handle systems that are off the public internet.